**New to Claude Code: what levers do I actually have over cost?**

*I just became responsible for our team's Claude Code usage and don't know where to begin.*

Think of it as two jobs, since Claude Code charges by API token consumption. The first is keeping spend visible and bounded: you track token usage, for example with the `/usage` command at the Claude Code prompt, and you set spend limits for the team.

The second job is bringing the cost down. Claude Code gives you four areas to work on: context management, model selection, extended thinking settings, and preprocessing hooks. Tracking comes first in practice, because a usage baseline shows you what your team is consuming before you change any of those four.